Giving an AI assistant a memory of spoken conversations, while the recording, transcription and search all stay on the user's computer, is the stated purpose of one plugin in the Claude marketplace on claude.com. It covers three kinds of audio: meetings, voice memos and dictation. The listing presents the result as a conversation-memory layer that is private and owned by the user, available for recall by whichever AI the user connects. The plugin is named Minutes Conversation Memory.